**Some of our engineers run Claude Code with a Console key, and others go through a cloud provider. Will either group show up in the Compliance API?**

Neither group's Claude Code usage is included. Anthropic's Compliance API leaves out Claude Code usage that is authenticated with a Claude Console Developer API key, and it also leaves out Claude Code usage that runs through any cloud platform.

So when you work out what an export will contain, check how each engineer authenticates Claude Code and whether the usage runs through a cloud platform. The session transcript endpoints, like the other Compliance API content endpoints, serve Claude Enterprise data only. If usage from these two setups is absent from your export, the cause is the API's scope and not a pagination bug.